**Q: How do I change which plugins are attached to a Claude Tag bundle through the API?**

Use the Update Bundle Plugins method, one of the Claude API's beta organization endpoints for Claude Tag. It replaces the Plugins that a Bundle holds, and you call it as:

```
POST /v1/organizations/claude_tag/bundles/{bundle_id}/plugins
```

Put the Bundle's `capp_` identifier in the path and the Plugins you want it to hold in the `plugin_ids` array of the JSON body. The call replaces the list and does not append to it, so whatever you send in `plugin_ids` becomes the Bundle's entire set of Plugins. Some Bundles are managed in claude.ai, and an update of one of those returns HTTP 400.